**Finding out why a Claude reply ended (Python)**

When a reply from the Claude API ends and the cause is unclear, the response object itself records the answer. A developer using the Anthropic Python SDK keeps the message returned by `client.messages.create(...)` and inspects one attribute on it to learn why Claude quit generating text. That attribute is named `stop_reason`, and a single print call displays it:

```python
# message is the object returned by client.messages.create(...)
print(message.stop_reason)
```

For a reply that hit the output cap set in the request, this line prints `max_tokens`.